A backend developer has just cloned an unfamiliar Django project. When Claude tries `manage.py migrate`, a confirmation appears with the pending migrations already listed, and she wonders whether any of the project's code ran to produce that list.

It did. Blast Radius, the Claude Code mod that holds risky shell commands, gets the list by running the migration tool's own status command, for example:

```bash
python3 manage.py showmigrations
```

That command loads the project's code, and it does so before she chooses Proceed or Cancel. Pressing Cancel refuses the migration itself, but the code has already been loaded by then. With a project she hasn't read yet, she should keep that order in mind. If the status command fails, the pane says it couldn't list the migrations.